Claude Design works inside Claude conversations as of Anthropic's beta update of September 16, 2026. The announcement put it this way: "Claude Design now works inside your conversations." Its illustration showed a chat asking for a holiday window sign, with the Claude Design file opening on a canvas beside that chat. The design can then be edited with Claude or directly.